When Claude connects an organization's user automatically, the connector's MCP server sees a bearer token of the same kind that interactive OAuth produces. The difference lies in how the token was obtained. In place of a consent screen, Claude handed the authorization server a signed JWT, which the server checked before issuing the access token. That JWT is called an identity assertion, and the mechanism is Enterprise Managed Auth, available on Claude Team and Enterprise plans.